A security director at a large company is comparing vendors. She wants a tool that spots attacks as they happen and acts on them automatically, and she asks whether any such vendor has built its whole product around an AI model rather than adding a chat box to an older tool.

Anthropic's customer case study on Artemis describes one. Artemis is a cybersecurity startup in North America building an AI-native protection platform for enterprise security teams, offering real-time detection and automated response. It is a Claude Platform customer, with AWS listed as its partner. Claude appears in two places at Artemis. It supplies the core reasoning that powers the company's security agents, and it is part of the engineering workflows that build and maintain those agents.